**Q: Are workflow threads in Managed Agents some special object type? I'm building an inspector panel and want view, message and stop buttons on every thread.**

Their `type` is the ordinary `session_thread`. Claude Managed Agents (beta) creates them on the server as a dynamic workflow run needs them, and they don't count toward the 25-child-thread limit.

Of your three buttons, only view works directly. Listing, reading and streaming behave the same as for any child thread. Sending input to a run's thread isn't possible, and neither is interrupting one by its ID, so disable those two controls when a thread belongs to a run. You can spot such a thread by its non-null `workflow_run_id`. To halt the work, ask the agent to stop the run, which is how a run's threads get stopped.